**tres-wallets-upload: duplicates within a batch**

The tres-wallets-upload skill, included in the TRES Finance plugin for Claude Code, creates wallets in Tres Finance as a batch after validation and a preview. Its rule for a duplicate inside the batch is that Claude marks both rows as errors, not only one of them. The user must then remove or fix one of the two rows.